An engineering manager asks who double-checks the automated auditor before results reach his team. In the Claude Security plugin's configuration interaction audit, a clean agent does, through adversarial validation.

Every finding in both classes, implicit disabling combinations and inconsistent combinations, goes to that agent. It receives the exact option names and values, the claimed joint effect, and the affected enforcement point, which is the code location where the security check executes. It never receives the auditor's trace or notes.

Only confirmed findings enter the report and the counts. Refuted and unresolved items are recorded separately. Byproducts flagged to the user, such as an undocumented single-option disable or a likely vulnerability, go to a clean agent too. The findings and counts the manager reads therefore include only those that the clean agent confirmed.